Marisol runs IT for a logistics company and has been asked to bring Claude to every department. Her notes are one long list of choices: who gets which tools, who pays, who watches usage. She can't tell which to settle first.

A Claude Enterprise rollout is planned as five connected decisions: Structure & Identity, Access, Governance, Spend and Visibility. Structure comes first because it defines the groups, and the other decisions attach their settings to those groups. Visibility reads across all of it.

So Marisol sorts her list under the five headings and starts with how many organizations to run and which groups to create. Once those groups exist, each choice about tools, connectors, customization review and spend caps has a group to attach to.